**Honestly confused about partial tiles in the Access Transparency log. What are the rules, and do I have to write special handling?**

A partial tile is a hash tile or entry bundle that has not filled yet, addressed with the suffix `.p/{width}`. In the transparency log (beta), the Compliance API sends it with `Cache-Control: private, no-store`, because it is superseded as the tree grows. After the tile fills, asking for the earlier partial form can yield `404` even though the full tile exists.

Recovering from that `404` is the client's job under the C2SP tlog-tiles specification: request the full tile, the same path without the `.p/{width}` suffix. Standard tlog-tiles clients already perform this fallback, so you need to write it only if you build your own fetcher.